**Adding guidance each time a Claude Code session moves to Opus**

To give Claude an instruction whenever the session lands on any Opus model, pair the pattern `.*opus.*` with a command that echoes the instruction. Claude Code tests the pattern against the canonical name of the newly active model, using the same matching rules that PreModelSwitch hooks use. The pattern goes in the `matcher` of a PostModelSwitch entry, an event that fires after the model changes in v2.1.251 onward.

```json
{"hooks": {"PostModelSwitch": [{"matcher": ".*opus.*", "hooks": [{"type": "command", "command": "echo 'On Opus, delegate implementation work to subagents and keep this conversation for planning and review.'"}]}]}}
```